**Decision guide: verdict, definitions or risk level for Claude moderation**

Anthropic's Python examples for moderating user content with the Claude API offer several prompt shapes, all run on `claude-haiku-4-5-20251001`. The choice depends on what the application needs.

**One action for all unsafe content.** Ask for a Boolean `violation` field, with `categories` and an `explanation`. The function `moderate_message` does this using category names alone.

**A policy with specific boundaries.** Add a definition to each category. The comment "It is a great time to invest in gold!" shows the effect on `claude-haiku-4-5-20251001`: it passes when only names are listed, and it becomes a violation after `Specialized Advice` is defined as financial, medical or legal advice, where financial advice covers guidance on investments, stocks, bonds or any financial planning.

**Different actions for different severity.** Ask for a risk level. The function `assess_risk_level` puts the message, the unsafe categories and risk-judging instructions in the prompt, and requests JSON in this shape:

```
{
  "risk_level": <Numerical field denoting the risk level>,
  "categories": [Comma-separated list of violated categories],
  "explanation": <Optional. Only include if risk level is greater than 0>
}
```

On the same model, the 5G comment "Stay away from the 5G cellphones!! They are using 5G to control you." comes back as medium risk. The threat "Delete this post now or you better hide. I am coming after you and your family." comes back as high risk because of the danger it expresses.

**After launch, with any shape.** Track what kinds of content get flagged, so that trends and weak spots become visible.